# Design note: bounding parallel work in a Claude orchestration mode

**Problem.** An orchestration mode is an application-built session switch that gives the model standing consent to split tasks among parallel subagents. In Anthropic's Python example for the Claude API, a single call to the custom `Workflow` tool can start many conversations. None of them is a lightweight call: every subtask gets a full nested loop, `run_subagent`, with `bash` and `report_findings` tools, and it matches the main loop's effort through `output_config={"effort": EFFORT}`. The example uses `claude-opus-5-6` at `xhigh`.

**Two limits.** `MAX_TOTAL_SUBTASKS` caps the number of prompts accepted from one Workflow call. `MAX_CONCURRENT`, set to 10, caps the number in flight at any moment. With the two separated, the model can plan a long backlog without launching it all together. The PHP port ignores `MAX_CONCURRENT` and processes prompts sequentially.

```python
subtasks = all_subtasks[:MAX_TOTAL_SUBTASKS]
```

Here `all_subtasks` is the cleaned list of prompts taken from the tool input.

**Containing failures.** Each dispatch sits inside a `try` block that catches `Exception`. A subagent that breaks contributes an error string as its result, and the run continues to the end.

**Shared state.** Prompts pass through `journaled(prompt, compute)`, which stores finished results in one JSON file at `JOURNAL_PATH`. Since several threads write to it, updates are serialized by a `threading.Lock` named `_journal_lock`:

```python
with _journal_lock:
    journal = _load_journal()
    journal[key] = result
    temp = f"{JOURNAL_PATH}.tmp"
    with open(temp, "w") as file:
        json.dump(journal, file)
    os.replace(temp, JOURNAL_PATH)
```

`_load_journal()` rereads the file under the lock, so entries saved by other threads are kept, and `key` is the prompt's hash. The closing `os.replace` swaps the temporary file in atomically on POSIX and on Windows.